Commuters using a transit trip planner need live departure times, so its developer wants every answer to begin with a timetable lookup that Claude cannot skip. On the Claude API, compelling a call is known as forced tool use, and it is requested through `tool_choice` with `{"type": "any"}` or `{"type": "tool", "name": ...}`.

The choice of model decides whether that plan is possible. Eight models refuse both values: Claude Fable 5.1, Claude Fable 5.2, Claude Mythos 5.1, Claude Mythos 5.2, Claude Opus 5.5, Claude Opus 5.6, Claude Sonnet 5.5 and Claude Sonnet 5.6. Each answers with a 400:

```
tool_choice: type "tool" and "any" are not supported for this model.
```

On any of the eight, the planner sends `{"type": "auto"}`, asks for the timetable tool in the prompt, and retries when no call comes back. Claude Fable 5 and Claude Opus 5 accept the forcing values.